**Sequencing a two-week move from Claude Sonnet 4.6 for a catalog-description pipeline**

A retailer generates product descriptions from photos with Claude Sonnet 4.6 on the Messages API. It sends some work as batch requests and holds a Priority Tier commitment. One workable order for reaching Claude Sonnet 5.6 follows.

*Days 1 to 3: request shape.* Thinking is always on in Claude Sonnet 5.6, and thinking budgets, sampling parameters, and forced tool use return errors. The team swaps each thinking budget for an effort level in `output_config.effort`, drops sampling parameters, and replaces forced tool use with `auto` and strict tools. The short-caption path never used thinking, so it moves to adaptive thinking at `low` effort with a higher output limit.

*Days 4 to 6: pipeline limits.* Batch requests get capped at 128,000 output tokens. Any advisor that Claude Sonnet 5.6 rejects is replaced, and the code expects encrypted advice. Stored conversations replay through the account that produced them. Regional endpoints would need replacing only if calls went through Claude Models on Google Cloud (Google managed), and this team's calls don't.

*Days 7 to 9: cost and capacity.* The team compares token usage on a few whole requests. It budgets for more text and image tokens, since the same text produces about 30 percent more tokens than on Claude Sonnet 4.6, at a lower price per token. The code that rescales image coordinates is updated, and capacity is planned without Priority Tier.

*Days 10 to 14: tuning and rehearsal.* After the steps that all starting models share, engineers try several effort levels, set one, measure its cost, and review the prompts. A run in a development environment is the final step, and production traffic switches only after it.